No added precision and no unit conversion: an extracted value stays faithful to the clinical note, with a number parsed, a date left at its stated precision and a string trimmed. If several clear passages answer a variable, only the best becomes an entry, unless the field is `multivalued`, in which case each one does. These are the Step 2 rules for `value` in clinical-note-extract, a skill Anthropic publishes in the anthropics/healthcare GitHub repository.